Contextual suggestions are prompt suggestions and helpful tips that Claude in Chrome offers based on the website you're visiting. Their purpose is to give you a starting point with Claude. Claude in Chrome is the browser extension for Google Chrome that lets Claude read, click, and navigate websites alongside you, and it is available on paid plans: Pro, Max, Ultra, Team, and Enterprise.